**Q: Surely the agents in a workflow run know what day it is? I want each summary stamped with the time it was produced.**

They don't. Agents inside a Claude Managed Agents (beta) dynamic workflow run know neither the date nor the time. Have the workflow supply both by adding this to the main agent's `system` prompt:

```text
Take the current time inside the workflow and give the date and time to every agent.
```

Today the workflow can read the clock itself, so this works even for an agent that has no `bash` tool. Two cautions apply. The clock is in UTC, and the API doesn't promise that workflows can read it. The value each agent receives is the time the workflow took and handed over.